In a desktop subtitle editor, the login button opens a browser and a spinner appears. The vendor's server catches the redirect from Claude, and the editor asks that server every two seconds whether the login succeeded.

That design is unsafe with Sign in with Claude, a beta service, for any waiting desktop, CLI or mobile app. An attacker can start a sign-in in their own copy, send the link to a translator, and be signed in as the translator once she approves. Checking `state`, the value that ties a callback to its request, doesn't catch this, because a match doesn't show who approved.

The sign-in has to complete on the device that started it. The editor itself creates and stores `state`, `nonce` and the code verifier, opens the authorization URL in a browser, receives the callback, and checks `state` and `iss` (the issuer, `https://identity.anthropic.com/users`).